While setting up access to his work record, a data analyst wonders whether it is all or nothing. He mainly wants to ask about projects and meetings, and has no questions yet about goals or scores.

With the Find Your Great connector on the Claude marketplace, the choice is his. Find Your Great records what a person worked on, decided and changed, and the connector divides what Claude can read into six scopes, meaning categories of data: Work Activity, Career Signals, Patterns, Plans & Goals, Impact Updates and Team. The user picks which scopes to grant on the consent screen. For the analyst's purpose, Work Activity is the relevant one, since it covers activities, projects, decisions and meetings. He can grant that scope and leave the other five ungranted. Whatever he selects, the listing says that access is read-only.